Buying a company can take a rival out of the market, and a corporate development team needs to know how competition would look afterward. S&P Global's tear-sheet skill (anthropics/financial-services) addresses this by having Claude consider whether the target itself competes or whether the deal eliminates a competitor, identify the target's key competitors by name, and describe the post-acquisition shift in the landscape. That reasoning belongs to Competitive Displacement, a bucket of Strategic Fit Analysis in the Corporate Development tear sheet.